**A breaking change when leaving the 0.x releases**

Upgrading a C# project from a 0.x release of the Anthropic C# SDK's Amazon Bedrock package to a 1.x release crosses a change that was flagged as breaking. That change was support for a new API version, identified as 2026-10-21. It shipped on the same date, 2026-10-21, in Anthropic.Bedrock 1.0.0.